By the time a summary comes back, a conversation that never paused may hold more messages than were summarized. Replacing everything would discard the new turns, so the application has to know how much of the history the summary covers. It learns this by noting the message count at the moment it submits the current history for summarizing, for example 5 if messages 1 to 5 were sent. Sending the request and saving that count is the first step of background compaction, in beta on the Claude API.